**Spinning up a fresh Azure subscription in February 2027 for Claude Opus 4.5**

*I read that Microsoft Foundry keeps the model until late February, so we plan to create a test subscription early that month and run a last comparison. Any catch?*

Yes, that subscription wouldn't qualify for the later date. Anthropic's November 23, 2026 notice gave Claude Opus 4.5 (`claude-opus-4-5-20251101`) a retirement date of February 22, 2027 on Microsoft Foundry under one condition: the Azure subscription must have sent requests to the model before January 22, 2027. Every other subscription kept the standard date of January 22, 2027, the same one as on the Claude API. A subscription created in February can't meet that condition, and requests to a retired model fail. Run the comparison on a subscription that called the model before the cutoff.